**Q: We've got one ad that's performing really well, and I'd love to get more mileage out of it on other channels and in other markets. Can Runway Agent do anything with an existing winner?**

That case is one Runway describes directly. Its Claude Marketplace listing has a capability titled "Scale what works," which says Runway Agent turns a winning ad into new hooks, formats and languages for every channel. Runway Agent is the Claude-powered agent at the center of the Runway Creative platform. For your ad, the listing's claim covers three kinds of variation: different hooks, different formats, and versions in other languages. The successful ad serves as the starting point, and the agent produces the variants from it.